**Q: Want less frequent thinking from Claude. Does one fix work on all models?**

No. Claude can think more often than you want, for instance with a large or complex system prompt, and one option is telling it when to think:

```text
Thinking adds latency and should only be used when it will meaningfully improve
answer quality - typically for problems that require multistep reasoning. When in
doubt, respond directly.
```

Depending on the model, effort can be the better control. On Claude Fable 5.2, lower the effort level instead: in Anthropic's testing, an instruction to answer directly without deliberating didn't stop that model from thinking at `medium` effort and above. On Claude Sonnet 5.6, try `low` effort first, then add the prompt tested on that model to reduce thinking further.